**`event.name`, `event.timestamp`, and `event.sequence` in Claude Code events**

`event.name`, `event.timestamp`, and `event.sequence` appear on each of four Claude Code OpenTelemetry events: `hook_plugin_metrics`, `compaction`, `subagent_completed`, and `feedback_survey`. `event.name` holds the short name of the event, such as `"compaction"`. `event.timestamp` is an ISO 8601 timestamp. `event.sequence` is a per-process counter used for ordering events. Every one of the four events also includes all of Claude Code's standard telemetry attributes alongside its own specific fields.